**Chatty question, sorry! The bottom of my tool-routing function currently does `return {"error": "Unknown tool"}` for names it doesn't recognize. Now that my Claude loop catches exceptions, should that line change?**

Make it raise. In the error-handling version of Anthropic's Python calendar agent, `run_tool` (the function that routes a tool name to its code) ends like this:

```python
raise ValueError(f"Unknown tool: {name}")
```

The agent loop's `except Exception as exc` catches it and builds a `tool_result` with the message as `content` and `"is_error": True`. An unrecognized name therefore travels the same path as any other tool failure. A returned dict would go through the success branch and reach Claude without the `is_error` flag.